**Q: After I finish an intake, what will the `matter.md` file actually contain?**

The `/matter-intake` skill of the litigation-legal plugin (anthropics/claude-for-legal) writes its narrative intake to `~/.claude/plugins/config/claude-for-legal/litigation-legal/matters/[slug]/matter.md`, where `[slug]` is the matter's identifier. The template begins with a work-product header that differs by role. The matter name comes next, with its slug, opened date, our role and status.

The body sections are Identification, Conflicts, Risk triage, Materiality, Outside counsel, Internal owners, Legal hold, Key dates, Initial theory and Open questions. A Seed documents table ends the file, listing each document beside its path or pointer, or "not yet shared".